**After Claude finds matches with tool search, should my app send another request containing the schemas for those tools?**

That step isn't needed. A search with the tool search tool produces `tool_reference` blocks identifying the tools that matched, and the Claude API automatically expands them into full tool definitions. It can do so because your request already includes every definition in the `tools` array, deferred ones included. With the expanded definitions in context, Claude selects from the discovered tools and calls them. Your application's job begins at that call: it runs the tool and returns a `tool_result`. Tool search is supported on Claude 4.5 and later models, for example `claude-opus-5-6`.